**What "covers" means for `workspace_ids[]`**

The `workspace_ids[]` filter of the Claude API's List Telemetry Destinations endpoint (`GET /v1/organizations/telemetry_destinations`) matches destinations that cover a requested workspace. Coverage holds in three cases: the destination's `workspaces.type` is `all`, its `include` list has the workspace, or its `exclude` list doesn't have the workspace. These rules apply to IDs of the organization's own workspaces, and any other ID matches nothing. The first case looks like this in a destination:

```json
{
  "workspaces": {
    "type": "all"
  }
}
```